# Decision guide: what OAuth client does a managed MCP server need in Claude Desktop?

Each remote managed MCP server entry in Claude Desktop has an **OAuth** menu, found on the **Connectors** page of the Enterprise Admin Console under **Desktop 3P**. The right setting depends on the server's identity provider, the OAuth service that its vendor runs. When the setting asks for less than the provider requires, the error tells you what to add.

**Does the provider support dynamic client registration?** If so, choose **Auto-register (dynamic client registration)** and register nothing. If it doesn't and you chose this setting anyway, the user sees "Couldn't connect to {server} because it doesn't support automatic client registration". Alternatively, `main.log` on the device records that the authorization server does not support dynamic client registration.

**Does it require a client that you register?** Then fix the error above in three steps:

1. Register a public client with this redirect URI:

   ```text
   http://127.0.0.1:53280/callback
   ```

2. Set **OAuth** to **Bring your own client**.
3. Fill in **Client ID**.

**Does it also require the client's secret?** The sign of a missing secret comes late. The browser step succeeds, the connection then fails, and `main.log` records the token endpoint's error, for example `client_secret is missing`. The entry has a **Client ID**, but the provider rejects token requests that arrive without the secret. Add the secret, in **Client secret** or **Client secret helper script**, and fill in **Authorization server** as well.

**Known cases.** Google Cloud and Box both belong to the last group: each needs an OAuth client that the administrator registers plus that client's secret. For either server, prepare the client ID, the secret and the authorization server before adding the entry.